**Am I right that after launching a test with the TheySaid plugin, I can follow it and read the results without leaving my Claude conversation?**

Yes. The TheySaid plugin for Claude, which runs AI usability tests on apps, prototypes and designs, keeps the follow-up work in the chat. Its marketplace listing names four things you can do there: check a test's status, explore the results and the themes in them, compare across projects, and dig into individual responses. All four happen, in the listing's words, "without ever leaving the conversation", so you can go from asking whether a test has finished to reading a single response in the same chat.